**How to turn on risk detection in self-hosted Claude Managed Agents**

Risk detection is a feature of self-hosted Claude Managed Agents. It runs checks that review the recent sessions of agents you select, and it reports the risks it finds for each agent. You turn it on in the console on your own server.

Confirm three things before you start:

- The server runs a self-hosted Claude Managed Agents release that includes risk detection. If it doesn't, upgrade the server.
- You have the `admin` role.
- The server's inference credential can call Claude Haiku 5.5, model ID `claude-haiku-5-5`, at your inference provider.

If you want alerts by email, set up email on the server first.

Then follow these steps:

1. In the console, select **Risk detection** and click **Turn on risk detection**.
2. Review the agents and uncheck any that you want to leave out.
3. Click **Turn on for all agents**.

Step 3 starts real work. The first check begins immediately, sends the content of recent sessions to your inference provider, and produces calls that are billed to you. Finish unchecking agents before you click the button.

While the check runs, the **Risk detection** page displays **Check running**. Expect to wait up to several minutes. When the check ends, the page lists one row for each risk and agent, with high risk at the top.